The Messages API and Claude Managed Agents are the two ways Anthropic offers to build with Claude. The Messages API gives direct model prompting access, which makes it the right fit for custom agent loops and fine-grained control. Claude Managed Agents, currently in beta, is a pre-built, configurable agent harness that runs in managed infrastructure. Its best uses are long-running tasks and asynchronous work. The two differ in who supplies the agent loop: the developer writes it on the Messages API, while Managed Agents already includes it.